`from anthropic import AnthropicBedrock` brings in the Python class used for Claude Managed Agents on Amazon Bedrock (beta). Construct it with empty parentheses:

```python
from anthropic import AnthropicBedrock

client = AnthropicBedrock()
```

Keys are not passed to the constructor in this pattern because the client locates credentials through the default AWS credential chain. Those credentials should belong to an IAM role, and the environment should have `AWS_REGION` set and `AWS_BEARER_TOKEN_BEDROCK` unset.